**Q: Replaying requests captured on an older model against Claude Fable 5.2 to count broken thinking blocks. Getting 400s that look unrelated. Why?**

Claude Fable 5.2 rejects some request shapes before the preserved-thinking check (which matches replayed `thinking` blocks against the conversation history) ever runs, so those requests tell you nothing about history edits. The rejected shapes are:

- `thinking.type` set to `enabled` or `disabled`
- a forced `tool_choice`, either `any` or `tool`
- an assistant prefill as the last message
- non-default `temperature`, `top_p` or `top_k`

Captures from an older model may contain any of these. Go through the capture, list the ones present, and convert them before you replay anything through the Claude API for measurement.